**I'm brand new to Claude Managed Agents. Can I just open a session and start chatting with it?**

Not as your first call. In Claude Managed Agents (beta), a session requires an agent that already exists, so creating the agent is step one of every flow. An agent is a saved agent configuration, created with `POST /v1/agents` (operation CreateAgent). Once it exists, you create a session with `POST /v1/sessions` and reference the agent there. Passing the agent's ID as a bare string, such as `agent="agent_abc123"`, uses its latest version.

Raw HTTP calls to these endpoints need the `anthropic-beta: managed-agents-2026-04-01` header. In the Python and TypeScript SDKs the two methods are `client.beta.agents.create` and `client.beta.sessions.create`, and the SDK adds that header for you.